Late on a Friday, a solo founder's Android build of her Flutter video app stops during Java compilation, complaining that it cannot find a Zoom class. The Dart code looks fine to her.

The message is `ZoomVideoSDKDelegate not found`, and the Flutter setup guide in the Zoom plugin, a partner-built Claude plugin in Anthropic's knowledge-work-plugins GitHub repository, gives a fix for it. If Java compile fails with that error, add the Zoom Android artifacts to the app module's dependencies:

```kotlin
dependencies {
  implementation("us.zoom.videosdk:zoomvideosdk-core:2.3.10")
  implementation("us.zoom.videosdk:zoomvideosdk-videoeffects:2.3.10")
  implementation("us.zoom.videosdk:zoomvideosdk-annotation:2.3.10")
  implementation("us.zoom.videosdk:zoomvideosdk-whiteboard:2.3.10")
  implementation("us.zoom.videosdk:zoomvideosdk-broadcast-streaming:2.3.10")
}
```

There are five Zoom Video SDK artifacts: core, video effects, annotation, whiteboard and broadcast streaming. All belong to the `us.zoom.videosdk` group, and the guide shows each at version 2.3.10. The step is conditional on that compile failure appearing.